`SDKPluginInstallMessage` is the plugin installation progress event of the TypeScript Agent SDK. It is emitted when `CLAUDE_CODE_SYNC_PLUGIN_INSTALL` is set, which lets an application track marketplace plugin installation before the first turn. Of its four statuses, `started` and `completed` bracket the overall install, while `installed` and `failed` each report on an individual marketplace and include `name`.

```typescript
type SDKPluginInstallMessage = {
  type: "system";
  subtype: "plugin_install";
  status: "started" | "installed" | "failed" | "completed";
  name?: string;
  error?: string;
  uuid: UUID;
  session_id: string;
};
```